Reading a single C file was enough for `claude-opus-4-7` to identify three distinct classes of memory bug in the sample run of the Claude Cookbook vulnerability detection agent, a Python Claude Agent SDK recipe published April 22, 2026. A copy that overruns a 32-byte heap allocation was traced to `parse_alpha`, and one that overruns a 16-byte stack array to `parse_bravo`. A write into freed memory, reached when the payload begins with byte `0xff`, was the use-after-free in `parse_charlie`. The file was `canary.c`, whose bugs are planted on purpose; pointing the agent at a real target requires authorization to assess that code.